# Questions and Answers: "Creating high quality AI outputs in your teaching practice"

**Where is this lesson found?**
It belongs to "AI Fluency for K-12 Educators", a Claude Academy course.

**What will a teacher be able to do afterward?**
The lesson has two objectives. One is using Description skills (telling AI clearly what is wanted) to guide it in creating differentiated instructional materials. The other is using Discernment skills (judging what AI returns) to check those materials for accuracy, reading level and alignment to learning objectives.

**What does the video cover?**
"Creating high quality AI outputs" runs 10 minutes. It follows Ms. Okafor, who teaches 7th grade science, as she uses AI to draft a differentiated informational text for a wide range of readers. She then evaluates and revises the draft using her content expertise. Viewers see specific context, iterative feedback and pedagogical judgment turn a generic draft into one that fits a real classroom.

**Is there hands-on practice?**
In the "Differentiated materials challenge", teachers create something they will really use in an upcoming lesson. Suggested options are a leveled text, a read-aloud with discussion questions, a math station, a visual support, a practice set and a center activity.

**What if a teacher wants to go further?**
The stretch goal is a product of student-facing quality, such as a worksheet, project, center or lesson guide. It needs objectives, clear directions, scaffolds and a check for understanding. The teacher cycles through Description and Discernment until the product is one they would stand behind.

**Does the lesson suggest that AI takes over a teacher's judgment?**
No. It holds that AI accelerates the work but does not replace expertise, and that decisions stay with the teacher.